Curious what prompt sits behind a Claude Fable 5 conversation in the Claude apps or on claude.ai? That text can be read in full view rather than guessed at, because the Claude Platform release notes include it among their system prompts. Look for the Claude Fable 5 system prompt at https://platform.claude.com/docs/en/release-notes/system-prompts/overview#claude-fable-5. It is described as the prompt for those two surfaces, claude.ai and the Claude apps.